The egress gateway is the component of self-hosted Claude Managed Agents that makes environment variable credentials work. With this kind of credential, the sandbox where an agent's commands run contains a placeholder and never the secret itself. The egress gateway writes the real value into the agent's requests, so a command can still call the service that requires the secret.